**Executable paths in organization policy need approval in Claude Code**

A delivered setting that tells Claude Code which executable to run is not applied silently in sessions where Claude Code asks users to approve server-managed settings, the policy it fetches from Anthropic's servers. The user sees the security approval dialog first, and refusing ends the session because Claude Code exits. In the sandbox configuration, three keys point at an executable in this way: `sandbox.ripgrep`, `sandbox.socatPath` and `sandbox.bwrapPath`.